**Why a Claude Code dashboard may show no internal errors**

A team that runs Claude Code on Amazon Bedrock, Google Cloud's Agent Platform or Microsoft Foundry will see an empty panel if it charts caught internal errors from OpenTelemetry data. The same holds for any session in which `DISABLE_ERROR_REPORTING` is set. The empty result doesn't show that nothing went wrong, because under those conditions Claude Code doesn't send the event that would report such errors, `claude_code.internal_error`.